When an agent's shell exits with status 137, the application may want to report it for one turn without altering its usual reminder. The Claude Messages API allows a second system entry reading "The shell exited with status 137." to follow the reminder, both placed after the last user message. The model receives both texts in the order given. Each entry is a turn-scoped system message, marked `clear_at: "next_user_message"` and sent with the `mid-conversation-system-clear-at-2026-08-21` beta header.